**Organ function criterion in the clinical-trial-protocol skill**

The organ function inclusion criterion in the clinical-trial-protocol skill (Anthropic's anthropics/healthcare repository) can be written two ways. Claude either lists specific values or states "Adequate organ function as defined in Table X" and, if the requirements are complex, generates a 15-parameter table titled "Laboratory Values for Inclusion". Its hematological values are absolute neutrophil count (ANC) ≥1.5 × 10^9/L, platelets ≥100 × 10^9/L and hemoglobin ≥9 g/dL. Its renal values are creatinine clearance ≥50 mL/min (Cockcroft-Gault) or serum creatinine ≤1.5 × ULN, the upper limit of normal.